The readiness matrix in Anthropic's Enterprise AI Transformation Guide for Retail is a self-assessment table with eight dimensions: executive commitment, customer data infrastructure, omnichannel integration, merchandising and planning systems, peak season resilience, brand and content governance, vendor and partner ecosystem, and store technology readiness. A retailer gives each dimension a score from 1 to 6. Those scores fall into three levels, named "Building foundation" (1-2), "Growing capability" (3-4) and "Transformation ready" (5-6).